**Relabeling a released Claude plugin**

An author who wants a published Claude plugin to show a new label should change `displayName` in `.claude-plugin/plugin.json`. The field to leave alone is `name`, because it is the value people use to install and refer to the plugin, and it has to stay fixed once the plugin is released. That makes the first choice important: pick hyphenated lowercase words particular to the product. In this manifest excerpt, only the second line may be edited after release:

```json
"name": "expense-reports",
"displayName": "Expense Reports"
```